# Comparison: what a developer's own settings can change under `settings-hipaa.json`

Claude Code reads settings from several scopes, including an organization's managed settings and a developer's own files. The README for the HIPAA settings example in the anthropics/claude-code repository explains where the sample `settings-hipaa.json` holds firm and where a developer's entries still count.

| Setting in the sample | Can a developer's settings affect it? |
|---|---|
| `allowedHttpHookUrls` | Yes. The list merges across scopes, though `allowManagedHooksOnly` is what decides which hooks run. |
| `sandbox.excludedCommands` | Yes. It also takes a developer's entries. |
| `sandbox.filesystem.allowWrite` | Yes. Widening it to the home directory lets a sandboxed command write shell startup files. |
| Auto mode lists `environment`, `soft_deny`, `hard_deny` | By addition only. Each pins `"$defaults"`, so built-in entries can't be replaced. |
| An auto mode `soft_deny` entry | Yes. A developer's `allow` entry can override it. |
| User and project subagent files | They don't load while `strictPluginOnlyCustomization` is set. |

For the three lists that merge across scopes, the README says to treat the managed values as defaults. For the `soft_deny` case, it says to put anything that must always be blocked in `permissions.deny`.

The last row matters when an organization removes auto mode, the mode in which a classifier reviews actions in place of a person. Setting `disableAutoMode` to `"disable"` removes it, and the README advises keeping `strictPluginOnlyCustomization` alongside that setting, because user and project subagent files are able to declare a permission mode of their own.